**Connectors in Claude Cowork**

Connectors link Claude to the tools you use, so that in Claude Cowork it can work directly with your systems. The setup rule is one connector per tool: add a connector for each tool you want Claude to use. You control the permissions and the access. Connecting tools is part of setting up workflows such as a competitive teardown.